**In a Claude Managed Agents custom tool, I mark a parameter mandatory by putting `"required": true` on the property, don't I?**

Use a `required` array next to `properties` and list the property names in it. The `input_schema` of a custom tool, which is a developer-defined tool declared with `"type": "custom"` on `POST /v1/agents`, is an object schema with those two keys. For a linter tool named `run_linter` it reads:

```json
"input_schema": {
  "type": "object",
  "properties": {
    "file_path": { "type": "string", "description": "Path to lint" }
  },
  "required": ["file_path"]
}
```

Inside `properties` there is a single entry, `file_path`, typed as a string and described as "Path to lint". The line `"required": ["file_path"]` is what makes it mandatory. The request that creates the agent carries the beta header `anthropic-beta: managed-agents-2026-04-01`.